**I'd prefer ECDSA over Ed25519. How do I produce the file that the MCP Registry checks for HTTP authentication?**

Generate a key on the `secp384r1` curve, derive the compressed public key, and write the proof record with `k=ecdsap384`:

```bash
openssl genpkey -algorithm EC -pkeyopt ec_paramgen_curve:secp384r1 -out key.pem

PUBLIC_KEY="$(openssl ec -in key.pem -text -noout -conv_form compressed | grep -A4 "pub:" | tail -n +2 | tr -d ' :\n' | xxd -r -p | base64)"
echo "v=MCPv1; k=ecdsap384; p=${PUBLIC_KEY}" > mcp-registry-auth
```

Run this in your server project directory. You end up with `key.pem`, used later to log in, and `mcp-registry-auth`, which you host at `/.well-known/mcp-registry-auth` on your domain. Unlike Ed25519, the ECDSA P-384 path works with the LibreSSL that macOS ships. The official MCP Registry is currently in preview.